**Claude's default tone and how to change it**

Claude's default tone is helpful and professional, and it may not match what a given piece of writing needs. Changing it requires no special syntax, because a plain-language description is enough. "Make this more conversational" loosens the voice, while "This should sound authoritative and formal" moves it the other way. Another option is to give Claude an example of writing in the style you want.